**`programs.efs` and its two layers of `status`**

On a Claude Platform user profile, `programs.efs` reports a customer's Enterprise Frontier Safeguards (EFS) standing at two layers. The outer `status` takes one of three values: `pending`, `active`, or `rejected`. Every entry inside `features` has a separate `status` limited to `active` or `inactive`. An approved profile shows:

```json
{
  "status": "active",
  "features": {
    "data_retention_exemption": { "status": "active" },
    "cmek": { "status": "active" },
    "storage": { "status": "active" },
    "human_review_exemption": { "status": "active" }
  }
}
```

The API reference covers this object as `user_profile_efs_program` on `user_profiles`.